**Fixing a refused credentials file without listing hosts**

*Claude Desktop refuses our Google credentials file because the impersonation URL is our own host. I'd rather not touch Claude Code managed settings. Is the host list really the only fix?*

There's a second one: replace the file with a credential helper. Claude Desktop 18.57950.2 and later, on 3P with Google Cloud's Agent Platform (formerly Vertex AI), refuse files whose `token_url` or `service_account_impersonation_url` is outside Google's own services. Rather than adding your host to `CLAUDE_CODE_GOOGLE_CREDENTIAL_HOSTS`, set `inferenceCredentialHelper` in place of the file. The helper is an executable on each device that prints a token, which the app sends as the bearer token on each inference request. If your configuration sets `inferenceCredentialKind`, change its value to `helper-script`.